**Q: If I set company-wide Claude Code configuration as an admin, a developer's own user or project settings will still win, won't they?**

They won't. With Claude Code, admins can push configurations and permitted MCP tools to all users through enterprise managed policy settings, and those settings take precedence over user and project settings. MCP is the Model Context Protocol, Anthropic's open standard for connecting AI models with external data sources and tools. Anthropic's guide "Scaling agentic coding across your organization" says this centralized approach transforms Claude Code "from a powerful but potentially inconsistent individual tool into a governed, enterprise-ready development platform."